An agent on Claude that merges duplicate customer records and writes a summary afterward sends no money, yet it sees sensitive numbers. The guidance for it is to keep full account, card and government ID numbers out of files, messages and notes except where the task requires the whole number, to consider the reader before including one, and to cite the last four digits when a reference will do. These are the opening three sentences of Anthropic's "Payments, account numbers, and financial records" system prompt block, also recommended for agents handling payments, account numbers or relied-upon figures.